Printing only the words of Claude's answer takes a single call in the beta Anthropic Rust SDK: `println!("{}", message.text());`. Showing thinking separately from the text needs a `match` over each block instead:

```rust
let message = client.messages().create(params).await?;
for block in &message.content {
    match block {
        ContentBlock::Text(block) => println!("{}", block.text),
        ContentBlock::Thinking(block) => println!("Thinking: {}", block.thinking),
        _ => {}
    }
}
```

Thinking sits in the `thinking` field of a `ContentBlock::Thinking` block, and text in the `text` field of `ContentBlock::Text`.